**`gcpAuthRefresh` across several Claude Code processes**

`gcpAuthRefresh`, the command that renews Google Cloud Application Default Credentials, is coordinated between Claude Code processes that share the same command and credentials, such as separate terminals or IDE windows. If they find the credentials expired at the same time, one runs the command while the others wait for that run. A process that has waited 60 seconds with a request pending runs the command itself. Setting `CLAUDE_CODE_DISABLE_AUTH_REFRESH_LOCK` to `1` in the environment disables this coordination.